The developer of a chemistry homework helper on `claude-opus-5-6` turned on automatic handover of declined requests, yet a few questions still end in a refusal. He suspects a bug in his C# code, which sets these properties on a `client.Beta.Messages` call:

```csharp
Fallbacks = new Default(),
Betas = ["server-side-fallback-2026-07-01"],
```

The code is correct. This is the `"default"` form of server-side refusal fallback, a beta feature documented only for the Claude API and Claude Models on Google Cloud (Anthropic managed). Its outcome depends on the category of the decline. Where the category has a recommended fallback model, that model re-serves the request inside the same call. In every other category the refusal stands.

The helper therefore still needs a branch for `StopReason == "refusal"`, where it can show the student a suitable message.